Marta runs IT for a logistics firm, and she has been asking developers not to merge anything into the plugin repository on Fridays, because staff laptops pick up whatever lands on the main branch. Claude Desktop on 3P has a proper tool for this: a pin on the plugin marketplace entry. A plugin marketplace is a `marketplace.json` catalog of Claude plugins, and a pin sets exactly which version devices get.

For a git marketplace, Marta sets `ref` to a full 40-character commit SHA in her `allowedPluginMarketplaces` entry:

```json
{
  "source": "github",
  "repo": "acme-corp/claude-plugins",
  "ref": "a1b2c3d4e5f6a7b8c9d0e1f2a3b4c5d6e7f8a9b0",
  "credentialKind": "userGit",
  "installationPreference": "auto_install"
}
```

A `url` marketplace, hosted over HTTPS, is pinned with `manifestSha256` instead, the hex SHA-256 of `marketplace.json`. An unpinned git marketplace follows the branch or tag in `ref`, or the default branch when `ref` is left out, which explains what Marta was seeing.